For Amazon Bedrock (bedrock-runtime), where keep-tail compaction is a beta reached through the InvokeModel API, model support spans all five Claude families. Keep-tail compaction summarizes earlier turns and keeps later ones verbatim. It works there with:

- Claude Fable 5.2, Fable 5.1 and Fable 5
- Claude Mythos 5.2 and Mythos 5.1
- Claude Opus 5.6, 5.5, 5, 4.8, 4.7 and 4.6
- Claude Sonnet 5.6, 5.5, 5 and 4.6
- Claude Haiku 5.5